When a job seeker using the Recruiter BFF plugin for Claude brings up an upcoming interview or screen, the plugin can prepare a guide specific to that role. The guide combines the job posting with the person's own background, and it gets updated as each interview round passes. Building and maintaining it is the work of the interview-guide-engine skill.